**We're planning a router that may hand a running conversation from Claude Fable 5.1 to a different Claude model. Is append-only history enough to keep the thinking usable?**

Append-only history takes care of one of two checks. The Claude API's preserved-thinking match asks whether the `system` prompt, the set of `tools` and the messages before a `thinking` block agree with what the block's `signature` recorded. Leaving sent content untouched satisfies that.

A separate model check decides whether the current model can read a given block at all, and the signature also records which model produced the block. That second question comes up when a conversation switches models mid-way, as your router would do. Passing the conversation match doesn't settle it, so treat the model switch as its own item when you design and test the router.